Claude Desktop v1.52386.0 (2026-09-10) deprecated an undocumented client-certificate fallback setting for third-party (3P) deployments. Releases from 1.49585.0 on no longer read it, because the app presents TLS client certificates natively. Deployments that still set it kept working unchanged, but the release scheduled an in-app deprecation warning for their users from November 3, 2026, and scheduled the setting to stop being accepted on November 17, 2026. The setting should be removed once every device is on 1.49585.0 or later.